**Q: There's a `templates` folder in my worker's working directory that the agent shouldn't modify. Any way to block edits there? TypeScript SDK, self-hosted Managed Agents.**

List the folder in `readOnlyRoots` on `AgentToolContext`, the object that defines the working directory and path policy for tool calls. The `write` and `edit` tools refuse any path under a directory in that list. Python calls the option `read_only_roots`, and Go calls it `ReadOnlyRoots`.

Know the limit before you rely on it. This is a guardrail for the file tools only, not a sandbox, and it does not constrain `bash`. If the agent has the `bash` tool, `readOnlyRoots` won't stop a shell command from changing files in `templates`. Managed Agents is a beta feature on the Claude API and Claude Platform on AWS.